Warp includes built-in evals, benchmarks and self-improvement, according to its listing on the Claude Marketplace. The listing ties these features to three results for teams: automating development, measuring performance and continuously improving. They are part of Warp's platform for cloud software factories, its term for specialized agents orchestrated to automate engineering workflows.